# Briefing: mocks and fixtures in the Browser Use Demo tests

**Subject.** The pytest suite in `browser-use-demo/tests/`, part of Anthropic's claude-quickstarts repository. The demo automates a browser with Claude through Playwright and a Streamlit interface. Its tests replace those outside pieces with mocks, which are stand-in objects under the test's control.

**Streamlit.** All Streamlit components are mocked so that the tests run without a running Streamlit server. The mocked names include `st.session_state`, `st.chat_message`, `st.markdown`, `st.write`, `st.error`, `st.code`, `st.image`, `st.chat_input` and `st.stop`.

**Other dependencies.** Three external dependencies are mocked, each for its own purpose:
- `BrowserTool`, to avoid Playwright dependencies
- `asyncio` event loops, for controlled testing
- environment variables, through pytest's `monkeypatch`

**Fixtures.** A fixture is reusable setup that tests share. `conftest.py` supplies these key ones:
- `mock_streamlit`: the complete Streamlit mocking setup
- `mock_browser_tool`: the BrowserTool mock
- `mock_asyncio_loop`: a controlled event loop
- `mock_environment`: sets up environment variables
- `clean_environment`: removes environment variables
- `sample_tool_result`: various ToolResult configurations
- `sample_messages`: diverse message structures
- `edge_case_messages`: messages designed to trigger edge cases

**What the helper tests cover.** State, event loops and the environment are also central to `test_streamlit_helpers.py`. That file tests `setup_state()` on fresh and partially initialized state, `get_or_create_event_loop()` across various loop states, and `authenticate()` with different providers and key states. It further covers environment variable handling, lambda evaluation during state initialization, thread safety and error recovery scenarios.